A strategy manager at a biotech firm keeps separate spreadsheets for drugs, competitors, trials and funding. None of them connect, so a question about which company owns a program in a given disease means manual cross-checking.

The Maven Bio plugin in the Claude marketplace offers data that is already connected. According to its listing, Maven Bio gives Claude real-time structured life sciences data of eight kinds: drug products, companies, clinical trials, indications, deals, financings, mechanisms and targets. An indication is the condition that a drug is meant to treat. The listing says these records are linked to each other and to the source documents behind them. For the manager, that means two kinds of connection: between one record and another, and between a record and the document that supports it.